**Grader frontmatter in a Claude Code plugin eval: `type`, `weight` and `arm`**

In a suite run with `claude plugin eval` (Claude Code v2.1.269 or later), a grader is a pass/fail check on what Claude produced, and its frontmatter configures it. The `type` field names the kind of check. Two further fields are optional: `weight` makes the grader count for more of the run's score, and `arm` controls how the grader is scored against the baseline, meaning the runs made without the plugin.

```markdown
---
type: llm
arm: with-only
---

PASS if <what a correct response contains>.
FAIL if <what a wrong or missing response looks like>.
```